The usage and estimated spend views in Claude for Government were announced in Anthropic's Claude changelog on Dec 17, 2026, under the heading "Usage and estimated spend views are now available in Claude for Government." They launched in beta. With them, Organization Owners can see how much Claude is being used and what the estimated spend is. Those same figures are also available through the Analytics API, which was released in beta as well.